# How to check an organization's connector settings with the Compliance API

The Compliance API reports how members of an organization can use connectors in Claude. Start by requesting the effective settings, using the organization's UUID in the path:

```http
GET /v1/compliance/organizations/{organization_id}/settings
anthropic-version: <version>
x-api-key: <key>
```

An organization that is unknown, or outside the API key's organization hierarchy, returns 404. Otherwise, look through the `settings` array for the names below.

1. Check file movement in both directions. `connector_file_downloads_enabled` tells you whether members can get files from connectors, and `connector_file_uploads_enabled` tells you whether they can send files to connectors.
2. Check requests for new connectors. `connector_requests_enabled`, shown to admins as "Let members request connectors", tells you whether members can ask for connectors that the organization does not have.
3. Check standing permissions. `connector_tools_default_always_allow` tells you whether a member can choose "Always allow" for a connector tool. Do not record false as "every call needs approval", because connector tools can still run without approval in some places, such as scheduled tasks. Some organizations have no admin switch for this setting. For Cowork and cloud sessions, also read `cowork_mcp_always_allow_enabled`.
4. Check who can connect company accounts. `connector_domain_guard_enabled` ("Restrict verified-domain connectors to your enterprise") tells you whether only the enterprise's Claude accounts can connect a service by signing in to it with an email address on a verified domain. The restriction applies to supported connectors.

If the last setting is missing, look at the key. `connector_domain_guard_enabled` describes the whole parent organization, so only API keys that are not restricted to a single organization receive it. It is true only while the parent organization has a verified domain.